An organization that wants signing keys found through OIDC discovery and JTI replay protection switched on does not need to ask for either when registering a trusted issuer in the Claude API. A two-field body is enough:

```json
{"issuer_url": "https://token.actions.githubusercontent.com", "name": "github-actions"}
```

With `jwks`, `check_jti` and `max_jwt_lifetime_seconds` omitted, the sample response reports `"type": "discovery"` inside `jwks` and `"check_jti": true`, the default settings. Tokens lacking a `jti` claim are still accepted without single-use enforcement. This minimal body is the example request for the beta Create Federation Issuer endpoint, `POST /v1/organizations/federation_issuers`.